**Q: I just installed the IP Counsel plugin from claude-for-legal, tried the cease-and-desist command, and was told it needs setup. Why won't it draft anything yet?**

The ip-legal cease-desist skill starts by having Claude load your practice profile, the file at `~/.claude/plugins/config/claude-for-legal/ip-legal/CLAUDE.md`. When that file doesn't exist, or still contains `[PLACEHOLDER]` markers, the skill tells Claude to stop and send you to the setup interview. The reason it gives is that the skill depends on three things the profile holds: your enforcement posture, your approval matrix and your practice-area mix. Run the interview that writes the profile:

```
/ip-legal:cold-start-interview
```